**Decision guide: update, archive or delete a Claude Managed Agents memory store**

A memory store (beta) is workspace-scoped memory that outlasts individual sessions, which makes it the right feature when an agent has to remember something in a later session. Because a store lives on independently, someone eventually decides what happens to it. Four operations act on a single store.

| Goal | Request | Operation |
| --- | --- | --- |
| Inspect the store's details | `GET /v1/memory_stores/{memory_store_id}` | GetMemoryStore |
| Change the store | `POST /v1/memory_stores/{memory_store_id}` | UpdateMemoryStore |
| Remove the store | `DELETE /v1/memory_stores/{memory_store_id}` | DeleteMemoryStore |
| Retire the store but keep it readable | `POST /v1/memory_stores/{memory_store_id}/archive` | ArchiveMemoryStore |

**Choose update** when the store stays in service. Note that the verb is `POST`, on the same path that `GET` and `DELETE` use.

**Choose archive** when writing should stop and no new session should use the store, but you still want to consult it. After archiving, writes are refused and new sessions cannot attach it. Reading through the API, deleting and redacting all continue to work.

**Hold off on archiving** if the store might be needed again. The operation is one-way, since no unarchive exists. Sessions get a store through a `{"type": "memory_store", "memory_store_id": ...}` entry in `resources[]`, supplied only at session creation, so any code that creates sessions with the archived store's ID must be pointed at a different store.

**Choose delete** when the store should be removed altogether.